**Test plan: exercising the unhappy paths of a structured outputs client**

This plan targets a client of the Claude API's structured outputs feature, covering JSON outputs (a schema for the response) and strict tool use (`strict: true`, a schema for tool input).

**Model matrix.** Choose from the supported IDs: `claude-haiku-4-5-20251001`, `claude-haiku-5-5`, `claude-sonnet-4-6`, `claude-sonnet-5`, `claude-sonnet-5-5`, `claude-sonnet-5-6`, `claude-opus-4-5-20251101`, `claude-opus-4-6`, `claude-opus-4-7`, `claude-opus-4-8`, `claude-opus-5`, `claude-opus-5-5`, `claude-opus-5-6`, `claude-mythos-preview`, `claude-mythos-5`, `claude-mythos-5-1`, `claude-mythos-5-2`, `claude-fable-5`, `claude-fable-5-1` and `claude-fable-5-2`. Test each generation that you deploy, because some causes of failure, such as enum values with different capitalization, differ on Claude 5.5 and earlier models.

**Test 1: low limit.** Set a small `max_tokens` (`maxTokens` in Java and PHP, `MaxTokens` in C# and Go). The client must reject any response with `stop_reason: "max_tokens"`, whether its output is short, empty or incomplete. Don't assert that the limit was fully used, since the response can stop before reaching it.

**Test 2: value absent from the input.** Send text that lacks a value for one property. A property that doesn't allow `null` might receive an invented value.

**Test 3: value present, property optional.** Claude might skip an optional property even though the input contains it. Tests 2 and 3 share a fix: keep the property required, and allow `null` when the input might lack it.

**Test 4: early stop during tool calls.** A strict call that doesn't match its schema is left out, and the calls after it go with it. Confirm that the client tolerates fewer calls than expected and, on a stream, a block that stays open.